**Worked example: three requests in one TRES Finance session**

Suppose an accountant is working in Claude Code with the TRES Finance Plugin. The plugin connects to TRES Finance's hosted MCP (Model Context Protocol) server at ai.tres.finance. Its marketplace listing states that it collects no usage telemetry and gives https://tres.finance/privacy-policy/ as the privacy policy.

**Request 1: "Sync our wallets."** Syncing wallets, like collecting data or pulling balances, is a request that tres-data-collection-commit is meant for. The skill starts a "Commit", the TRES Finance term for on-chain data collection. In this example the wallets were onboarded earlier, which matters because the skill covers wallets that have already been onboarded.

**Request 2: "Cross-check our TRES balances."** This wording fits tres-asset-balance-validation, which is intended for requests to validate, verify, cross-check or audit balances. DeBank is the point of comparison: the skill validates the wallet balances held in TRES Finance against it and generates a discrepancy report.

**Request 3: the accountant pastes an Arbiscan link and asks to record the transaction.** A blockchain explorer URL is one of the inputs that calls for tres-explorer-tx-to-ledger, whose job is to add an explorer transaction to the TRES Finance ledger. A link from Etherscan, Polygonscan, Basescan, Snowtrace or BscScan would fit the same skill, since these are named with Arbiscan as example explorers.

Each request maps to a different skill: one collects on-chain data, one compares balances with DeBank, and one adds a transaction to the ledger.